The stepping-down method lowers Claude model cost in a fixed sequence. It begins with an effort sweep on the model currently in use. If `low` passes the eval, the workload drops one model tier, and effort is swept downward again from that tier's default. Every move is a single notch checked against the eval. When no cheaper tier remains, the lever is exhausted, and the correct report says so instead of inventing another step.